**Q: When our deploy script crashes we just log it and move on. I assumed the Managed Agents session would notice and drop the tool call. Is that wrong?**

Yes, that's wrong. In Claude Managed Agents (beta, header `managed-agents-2026-04-01`), a custom tool call stays open until it has a result, so a failure still needs a `user.custom_tool_result`. Catch the exception and report it with `is_error` set to `True`. In Python, where `run_deploy` is your own code and `call_id` is the `id` of the `agent.custom_tool_use` event:

```python
try:
    text, is_error = run_deploy(tool_input), False
except Exception as error:
    text, is_error = f"Deploy failed: {error}", True

client.beta.sessions.events.send(
    session_id,
    events=[
        {
            "type": "user.custom_tool_result",
            "custom_tool_use_id": call_id,
            "content": [{"type": "text", "text": text}],
            "is_error": is_error,
        },
    ],
)
```

Because the send sits after the `try` block, both success and failure produce a result.